**I used to tune reasoning with a token budget. What's the knob now on Claude Sonnet 5.6?**

`output_config.effort`. A Claude Sonnet 5.6 request can't set a thinking budget and can't turn thinking off, so effort is the only request parameter that controls how much the model thinks. In the Python SDK:

```python
client.messages.create(
    model="claude-sonnet-5-6",
    max_tokens=20000,
    output_config={"effort": "low"},
    messages=[{"role": "user", "content": "..."}],
)
```

At `"low"`, Claude Sonnet 5.6 thinks less and can skip thinking on simpler requests. The cost is that it also checks its work less. Skipping remains the model's decision under adaptive thinking, so `"low"` doesn't guarantee a response without thinking.